After six months of using an AI assistant, a marketing analyst keeps a messy list of its quirks: made-up facts, forgotten details, ignored requests. The list keeps growing and explains nothing. He wants a small set of categories that accounts for all of it.

The Claude Academy course "AI capabilities and limitations" is organized around four properties of generative AI that serve this purpose:

- **Next Token Prediction**: where AI answers come from.
- **Knowledge**: what the model actually knows, and why it can be confidently wrong.
- **Working Memory**: what it is paying attention to right now, and what falls off the edge.
- **Steerability**: how much control instructions really give.

The course treats each property as a spectrum running from capability to limitation. The analyst can sort his list under these four headings and ask where along each spectrum a task landed.